In staging, a parking-garage operator's rate service starts rejecting agent tokens as slightly too long-lived. The developer's validator measures lifetime from the earliest timestamp that it finds in the token.

Staging was just upgraded from self-hosted Claude Managed Agents 0.17.0. For upgrades from 0.17.0 or earlier, the new release adds an `nbf` (not before) claim to agent tokens, set to 15 seconds before `iat` (issued at). Counting from `nbf` therefore makes each token look 15 seconds longer-lived. A service that limits a token's lifetime should measure it from `iat`.

The developer changes the calculation and leaves `nbf` optional. The old release doesn't send that claim, so the service shouldn't require it while a rollback is still possible.